# Decision guide: picking an MCP server type for a Claude Code plugin

The mcp-integration skill in the plugin-dev toolkit (anthropics/claude-plugins-official) has a server types reference which concludes that a plugin's Model Context Protocol (MCP) server type should follow its use case.

**Is the server local, custom or packaged on NPM?** Choose stdio, which runs the server as a child process that talks over stdin and stdout.

**Is it a hosted service that uses OAuth?** Choose SSE (Server-Sent Events).

**Is it a REST API with token authentication?** Choose HTTP.

**Does it need real-time communication in both directions?** Choose WebSocket.

## If the answer is stdio

The reference attaches four precautions to stdio servers. Check that command paths are valid, and do not execute a command that a user provides. Keep environment variable access limited, and keep file system access restricted.

## If the server needs a token

Tokens should never be hardcoded, according to the same reference. They come from environment variables instead. This stdio configuration points to a program inside the plugin and reads its API key from the variable `MY_API_KEY`:

```json
{
  "my-server": {
    "command": "${CLAUDE_PLUGIN_ROOT}/servers/custom-server",
    "args": ["--config", "${CLAUDE_PLUGIN_ROOT}/config.json"],
    "env": {
      "API_KEY": "${MY_API_KEY}",
      "LOG_LEVEL": "debug",
      "DATABASE_URL": "${DB_URL}"
    }
  }
}
```

An HTTP server takes its token the same way, through a header value such as `"Authorization": "Bearer ${API_TOKEN}"`, so the secret does not appear in the configuration file.